**Q: Claude Code ends my turn with "No response from API". Can I make it keep trying?**

Yes, set `CLAUDE_CODE_RETRY_WATCHDOG`. The error comes from Claude Code's first-byte deadline, a time limit for the API to answer a streaming request with response headers. On a connection where that deadline runs, Claude Code aborts the unanswered request at the deadline and re-sends it within the retry budget, its allowance of automatic retry attempts. By default, if the deadline fires for a re-send too, the turn ends with "No response from API".

With `CLAUDE_CODE_RETRY_WATCHDOG` set, Claude Code keeps re-sending instead of ending the turn there. The re-sends still stay within the retry budget, so the setting doesn't make retries unlimited.